**Why fake tool results become more likely when results arrive late**

Fake text has a better chance of passing as a tool's output when the real output shows up far from the call that asked for it. A 4-minute test run is an example: Claude can call other tools and answer the user before the tests finish. On the Claude Messages API, this delayed delivery comes from async tools, where a call is first marked `status: "running"` and completed later. Applications that use them face a higher chance of prompt injection imitating a result.